Three kinds of task see minimal AI adoption: those needing regulatory approval, those depending on dispersed tacit knowledge, and those requiring capabilities AI can't handle. Successful deployment, by contrast, is found where strong model capabilities meet low deployment barriers and quick adoption by employees. This account of where AI takes hold and where it stalls is given in the 2026 State of AI Agents Report.